**Code review: usage export for a Claude Console organization**

The script under review calls the legacy Usage and Cost API with cURL to get daily usage grouped by model:

```bash
curl "https://api.anthropic.com/v1/organizations/usage_report/messages?\
starting_at=2025-01-01T00:00:00Z&\
ending_at=2025-01-08T00:00:00Z&\
group_by[]=model&\
bucket_width=1d" \
  -H "anthropic-version: 2026-10-21" \
  -H "x-api-key: $WORKSPACE_KEY"
```

**Comment 1: wrong credential.** `$WORKSPACE_KEY` holds a workspace key, and keys confined to a single workspace don't work with this API. The endpoint belongs to the Admin API. Acceptable credentials are a Console Admin API key (`sk-ant-admin01-...`), an access token with the `org:admin` scope, or a personal or service account key scoped to the organization. With an Admin API key, the last line becomes:

```bash
  -H "x-api-key: $ANTHROPIC_ADMIN_KEY"
```

**Comment 2: cost has its own endpoint.** This request returns usage. Historical cost data comes from `/v1/organizations/cost_report`. The two reports are similar to the Claude Console's Usage page (`platform.claude.com/spending/api-usage`) and Cost page (`platform.claude.com/spending/cost`).

**Comment 3: the call differs on Google Cloud.** The pull request mentions reusing the script for Claude Models on Google Cloud (Anthropic managed). There, the usage endpoint is reached through the organization-level base URL, using Google Cloud credentials instead of an Admin API key. The only predefined IAM role that permits the call is `roles/claude.admin`.